**Q: Exact commands for removing a Helm install of the old beta MCP tunnel?**

Once the old connectors of a Claude Enterprise tunnel marked "This is a beta tunnel" are removed, run:

```bash
kubectl -n mcp-tunnel scale deployment/mcp-tunnel --replicas=0
kubectl -n mcp-tunnel wait --for=delete pod --timeout=330s \
  -l app.kubernetes.io/instance=mcp-tunnel,app.kubernetes.io/component=gateway &&
  helm uninstall mcp-tunnel -n mcp-tunnel
```

The first command scales the deployment to zero. The second waits up to 330 seconds for the gateway pods to be deleted, and the `&&` means that `helm uninstall` runs only if the wait succeeds. Repeat this for each install of the old tunnel with that install's own name (`mcp-tunnel` by default). A command that names `mcp-tunnel-3` acts on the new install.